Most of a contractor's week goes to editing login and session code for a client's web service. He worries about introducing a weakness without noticing and would like a warning while the change is being made.

The official Claude Code plugin security-guidance is meant for security awareness. It warns about security issues when editing. A plugin is an installable collection of skills, commands, agents and hooks.

The claude-automation-recommender skill, part of the claude-code-setup plugin in anthropics/claude-plugins-official, lists security-guidance in the Learning & Guidance group of its plugins reference. Its quick reference pairs the codebase signal "Security-sensitive code" with this plugin, which describes the kind of code he maintains. The recommender is read-only, so he adds the plugin himself and can then view its details:

```bash
/plugin install security-guidance
/plugin info security-guidance
```